**The first fold in the single-agent-loop-kit plan**

In Anthropic's single-agent-loop-kit, a fold turns a subagent into a skill, tools, or both in the main agent. The first fold on the plan's Worklist does something extra: it also turns the router, the component that sat in front of the subagents, into the main agent. From then on that agent may answer and call tools itself. The kit counts this conversion as part of the same change as the first fold.